**Testing the data retention exemption**

The data retention exemption, available through the Enterprise Frontier Safeguards (beta) application, can be verified with one request. Send it to a supported Covered Model, meaning a model that requires data retention, from a Legacy zero data retention (Legacy ZDR) workspace in an internal use organization. Success shows that the exemption is in place. Without the exemption, the request fails with a data retention error. A model outside the exemption's support fails identically. The test applies on Claude Platform, Claude Platform on AWS and Claude Models on Google Cloud (Anthropic managed).